During a design review for a travel-itinerary planner, someone asked which websites the agent could contact. The developer answered that Anthropic filters traffic, so it would stay on reasonable travel sites.

That misreads how Claude Managed Agents (beta) works. In a cloud environment whose networking type is `unrestricted`, sandbox code may contact any host on the internet apart from those on a general safety blocklist. A blocklist only removes certain hosts. It is not an allowlist, so it places no bounds on which remaining sites the agent visits, nor on what the agent does once there.

To give the reviewer a definite answer, the developer needs `limited` networking, where the reachable hosts are named explicitly:

```json
{
  "type": "limited",
  "allowed_hosts": ["flights.example.com", "hotels.example.com"]
}
```

Each bare hostname matches that exact host only. A pattern such as `*.example.com` matches every subdomain but not `example.com` itself.